A grid-shared channel is a Slack channel shared across Enterprise Grid workspaces, and whether Claude Tag answers in it depends on how those workspaces are paired. If all of them are paired to the same Claude organization, Claude Tag answers. If they are paired to different Claude organizations, it does not. When one of the workspaces has no pairing to any Claude organization, Claude Tag can answer provided that the app is installed for the entire Slack organization.